An operations chief counts five separate suppliers behind his company's phone bot, agent tools and analytics. He asks a colleague whether other executives in customer service treat the number of suppliers as a reason to pick one AI model over another.

Kelly Uhlrich, COO at Humach, did. In the Claude customer case study on Humach, a customer experience solutions provider, Uhlrich emphasized the importance of a unified solution for customer experience management that does not rely on multiple vendors. That priority made Claude's ability to handle multiple use cases within a single model family a significant advantage for Humach. The case study files this under versatility, one of four reasons Humach and Innovative Solutions chose Claude in Amazon Bedrock. It says the resulting solution lets Humach offer a fully integrated, AI-powered platform without relying on multiple vendors or technologies.